# Decision guide: shortening a Claude conversation that contains thinking blocks

This guide is for applications that send thinking blocks back to a Claude model with preserved thinking, where a prefix check compares each block with the conversation it came from. "Kept turns" are the turns you still send after the summary or cut.

**Do you need the kept turns and their thinking?** Let the Claude API write the summary through compaction (beta). A summary from your own code replaces the messages the thinking followed, and the kept thinking fails the check.

**Can you give up the earlier turns entirely?** Write the summary yourself and put it in one user message with the next instruction, and send nothing else from the history. No old thinking goes out, and new thinking is valid.

**Do you need the turns but not their thinking?** This case covers your own summary, a cut, and a pause after threshold compaction. Two options exist:

1. Strip the `thinking` and `redacted_thinking` blocks from those turns and leave every other block in place.
2. Set `thinking.block_binding.prefix_mismatch_behavior` to `"drop_block"` on each request that includes those turns. The setting requires the `thinking-binding-controls-2026-08-01` beta header.

Both options leave Claude reading the turns without that thinking, and output tokens can go up.

**Are you on Claude Sonnet 5.5 or Claude Haiku 5.5?** On these two models, `block_binding` works only with `thinking: {"type": "adaptive"}`. Under another thinking setting, option 2 is unavailable. Either satisfy every condition for kept thinking (compaction on a model with preserved thinking, kept turns sent unchanged directly after the summarized messages, and unchanged `system` and `tools`) or remove the blocks as in option 1.